`limits.max_live_subagent_threads` (environment variable `CMA_LIMITS__MAX_LIVE_SUBAGENT_THREADS`) is the most subagent threads that one session can hold at once on a self-hosted Claude Managed Agents server. It defaults to `25` and accepts `1` through `4000`. At the limit, the agent can't start another subagent. A thread counts until it is archived or terminated, so an idle thread still takes up a place. Agents belonging to dynamic workflow runs are not counted toward this limit.